Unity's official plugin for Claude Code ships curated skills that cover six topics. These are UI, 2D and tilemaps, in-app purchases, localization, multiplayer, and Shader Graph. For UI, the coverage includes both uGUI and UI Toolkit. The six topics fall under the plugin's broader stated scope, which is game development, monetization, and performance optimization.